`Stainless-Generated-From: <sha>` is the trailer on a commit that the generator produced in anthropic-sdk-rust; a hand-written commit has none. The SHA is the generator's own output for that commit, with no hand-written code in it. The repository's CLAUDE.md shows how to use it to check a line before changing it:

```sh
git log -1 --grep='^Stainless-Generated-From: ' --format='%(trailers:key=Stainless-Generated-From,valueonly)'
git fetch origin <sha>
git diff <sha> -- <path>
```

Lines that appear only on your side of the diff are hand-written.